A supply chain manager at a pet supply chain still exchanges order data with suppliers by hand, although the shops recently received new checkout systems with simple sales reports. He has to rate both areas for an AI readiness review.

The readiness matrix in Anthropic's Enterprise AI Transformation Guide for Retail scores them separately. Vendor and partner ecosystem runs from limited integrations with manual data exchange (1-2), through key partners connected with some API access (3-4), to an open ecosystem with real-time supplier coordination (5-6).

Store technology readiness runs from legacy POS (point of sale) with limited connectivity (1-2), through modern POS with basic store analytics (3-4), to connected stores with real-time inventory and associate tools (5-6). By these descriptions, he gives the supplier row a 1 or 2 and the store row a 3 or 4.